On his first day with a team that forked Anthropic's `commerce-agents` repository, Tomasz is handed two tickets: one about how a conversation turn streams, one about the loop that runs data analysis for store staff. He needs to know which files to open.

The package `merchant_agent_runtime`, the merchant agent's turn loop on the Messages API, has two modules. `orchestrator.py` holds `MerchantAgent`, with its constructor, `stream_turn` and `update_memory`, so the streaming ticket starts there. `analysis.py` holds `build_analysis_delegate` and `AnalysisRunner`, the loop behind the `run_analysis` tool, which covers the second ticket. To see the package called by a real host, Tomasz can read `examples/demo_common/merchant.py`: the repository's four example APIs are host applications built around the runtime.